# Worked Example: Getting Meeting Search to Return Results

A developer installs the partner-built Zoom plugin for Claude from Anthropic's knowledge-work-plugins repository and wants to search meetings through the Zoom MCP server. The plugin's zoom-mcp runbook guides each decision.

**Choosing the auth model.** The developer considers Server-to-Server OAuth, but the runbook says not to rely on it as a supported MCP auth model in this plugin. User OAuth is the documented execution path for Zoom MCP content tools, so the developer obtains a user token.

**The first search fails.** The server answers:

```
-32001 Invalid access token, does not contain scopes:[meeting:read:search]
```

The bracketed name identifies the scope, or token permission, that is absent. Here it is the semantic-search scope, so the developer adds `meeting:read:search` and mints a new user token. A missing `meeting:read:assets` would call for the same two actions. Had the brackets named `cloud_recording:read:list_user_recordings` or `cloud_recording:read:content`, the runbook's fix would be to add that scope.

**The second search runs but finds nothing useful.** The runbook attributes this symptom to missing AI Companion features or to data that is not indexed. The developer opens the Zoom web portal and goes to Admin → Account Management → Account Settings → AI Companion. Smart Recording and Meeting Summary are the two settings to confirm, because the runbook wants them on whenever semantic search, meeting assets or transcript-rich recording content is expected to be useful.

**Other options.** Enabling those two features is one of three suggested fixes for an unhelpful search. The developer can also widen the search window, or fall back to the `recordings_list` tool.